"What do these two numbers measure?" asks a developer wiring Claude to a marina's berth-map desktop program. She also isn't sure why a click would arrive with text attached, or what her method should hand back.

In a Python driver for Claude's beta computer toolset (a subclass of `BetaAbstractComputerToolset20260801`), coordinates are pixel positions in the image that `screenshot` returns. That method delivers base64 PNG data:

```python
def screenshot(
    self, context: BetaToolsetCallContext, input: BetaComputerScreenshotInput
) -> BetaScreenshotResult:
    data = self.display.png_base64()
    return BetaScreenshotResult(data=data, media_type="image/png")

def left_click(
    self, context: BetaToolsetCallContext, input: BetaComputerLeftClickInput
) -> None:
    self.display.click(input.coordinate, input.text)
```

Here `self.display` is her own desktop wrapper. `input.coordinate` is `[x, y]`, or `None`, which means click where the cursor is. `input.text` names a modifier to hold during the click, such as `"shift"`. The method has nothing to return, and Claude reads "Clicked."